Your responses to review cases in an Enterprise Frontier Safeguards (EFS) S3 bucket can be read and listed by Anthropic through the review role, but that role can't write, alter or delete them, and transcripts are unreadable to it. Cases, summaries and notices are different: Anthropic writes all three, and also reads and lists the cases. Removing them for good requires a session carrying one specific source identity, whose S3 actions are restricted to listing versions and deleting. That identity is `anthropic-efs-review-removal`.